On metric selection, the comps-analysis skill in Anthropic's financial-services repository offers two principles for comparable company analysis. "Less is more" holds that "5-10 metrics that matter beat 20 that don't". "Choose metrics for your question" holds that the set of metrics depends on what is being asked, which the skill illustrates by noting that a valuation analysis is not the same as an efficiency analysis.